**`claude self-hosted-runner` with the git proxy on**

`claude self-hosted-runner` starts a runner for a Claude Code self-hosted environment (public beta on Team and Enterprise plans). Run in a shell on the runner host, this form locks the runner to your account and turns on the Anthropic git proxy, which has Anthropic serve git for sessions:

```bash
claude self-hosted-runner --environment-secret-file '/etc/claude/environment-secret' --base-dir '<writable-dir>' --lock-to-account '<your-email>' --use-anthropic-git-proxy
```

Run it as a dedicated user or in a container, never as your own user, because the last flag deletes and replaces that user's global git config.